Over a semester, a university lab coordinator named Kwame has watched his group store a growing pile of documents through Anthropic's platform. He is building a small internal dashboard and would like to show them a page at a time instead of all at once.

The Files API now supports this way of working. Anthropic's changelog reports that when the Files API moved out of beta and became a stable API, files gained page-based pagination, meaning results can be worked through in pages.

The same announcement removed the need for beta headers on requests to `/v1/files`. Kwame can write his dashboard against that endpoint without a beta header and design its file view around pages. Page-based pagination arrived alongside a second addition for files, an optional expiration.